**Our Go service already gets AWS credentials the standard way. What's the least code to have it call Claude on Amazon Bedrock without handling keys?**

Pass `bedrock.WithLoadDefaultConfig` to `anthropic.NewClient`. That option, from the Anthropic Go SDK's `bedrock` package, uses the default AWS credential provider chain:

```go
import (
	"context"
	"fmt"

	"github.com/anthropics/anthropic-sdk-go"
	"github.com/anthropics/anthropic-sdk-go/bedrock"
)
// ...
	client := anthropic.NewClient(
		bedrock.WithLoadDefaultConfig(context.Background()),
	)

	message, err := client.Messages.New(context.Background(), anthropic.MessageNewParams{
		Model:     "global.anthropic.claude-opus-4-6-v1",
		MaxTokens: 256,
		Messages: []anthropic.MessageParam{
			anthropic.NewUserMessage(anthropic.NewTextBlock("Hello, world")),
		},
	})
	if err != nil {
		panic(err)
	}
	fmt.Println(message.Content)
```

The request goes to Claude Opus 4.6 on the `bedrock-runtime` endpoint. Watch your SDK version with that model. The latest SDK sends API version `2026-10-21` by default, and models numbered 4.6 or lower don't support it on Bedrock, so requests can return a 400 error. Pin the last major version before it.